**Before I write regex cleanup for my grader's replies: is there a Claude API feature that makes the judge's verdict parse properly?**

Yes, structured outputs. Put a JSON schema describing the verdict, such as a score plus a short explanation, in `output_config.format` on the judge call. With a schema in place, the parse is deterministic when the response's `stop_reason` is `end_turn`. That condition matters, so check `stop_reason` before treating the reply as a valid grade.

The alternative many people start with is a prompt line saying "respond with only JSON". It is the weaker option. The explanation field is free text, and unescaped quotes inside it break the JSON often enough to matter across an eval run.